The word "user" can turn up twice in one Claude Enterprise member record from the Admin API, with separate meanings. As the `type`, it labels the record itself. As the `role`, it means a standard member, and there it is one of five possibilities with `managed`, `owner`, `membership_admin` and `primary_owner`; each member has exactly one. The remaining fields are `email`, `name`, an `id` like `user_01AbCdEfGhIjKlMnOpQrSt`, and `added_at`, a timestamp like `2026-06-12T09:14:03Z`.